# Configuration review: edge rules in front of an MCP Registry verification file

A team plans to publish to the official MCP Registry (in preview) using `mcp-publisher login http`, which makes the Registry fetch `/.well-known/mcp-registry-auth` from their domain. Their hosting proposal has four settings, reviewed below.

**Setting 1: every path on `example.com` gets a `301` to `www.example.com`.** Change this. The Registry needs `200 OK` and does not follow redirects, so a `301` or `302` to another host or path, like any `3xx`, fails verification. Serve the verification path directly.

**Setting 2: an "under attack" rule challenges all non-browser traffic.** Change this as well. WAF, bot-management and "under attack" rules that challenge or block such clients are a usual reason for failure. Exempt `/.well-known/mcp-registry-auth` so that plain HTTPS clients get through, then retry the login.

**Setting 3: an IP allowlist, with a plan to add the Registry's single IP address.** That plan cannot work. The hosted Registry runs on Google Cloud, and its request arrives from Google Cloud addresses instead of a fixed address that can be allowlisted per request. An allowlist or geo-block that excludes Google Cloud ranges stops verification.

**Setting 4: a first trial on a staging name that resolves to a private address.** The Registry refuses loopback, private, link-local and carrier-grade NAT ranges by design, so the file must be reachable at a public address. While in the DNS settings, check for an `AAAA` (IPv6) record aimed at an unreachable address. Verification fails when none of the domain's public addresses can be reached, even though a browser may succeed over IPv4.